A plant manager at a make-to-order machine shop notices that her estimators finish a first price fairly quickly, then spend days on the back-and-forth that follows. She wants to know whether a quoting assistant covers that later work or stops at the first draft.

The `quote-build` skill in Anthropic's Claude for Manufacturing plugin covers it. Its reference file `revisions.md` calls this back-and-forth the negotiation loop and treats it as core behaviour rather than a follow-up feature. The stated reason is: "Most of an estimator's time goes into revisions, not first drafts."

In practice, when a customer comes back with a request, the skill tells Claude to revise the existing quote in place, preserve a change record, re-run the affected cost lines, and show the diff against the prior revision. The estimator releases the result.